A `paused_reason` of `{"type": "manual"}` on a Claude Managed Agents (beta) scheduled deployment means that someone paused it. In that state the cron schedule starts no new sessions, yet work in progress is unaffected, because sessions launched by prior runs keep going. A developer can also still start a manual run through the `run` endpoint. Unpausing removes the `paused_reason` value. The Python SDK call that puts a deployment into this state is:

```python
client.beta.deployments.pause(deployment.id)
```